Developers who want Claude to be better at building or debugging a Slint GUI (graphical user interface) application can find a plugin for that purpose in the Claude marketplace. According to its listing, it enhances Claude's ability to work with these applications, to debug them and to build them. The plugin's name is Slint AI Plugins, and its marketplace page carries an "Add to Claude" link.